A spreadsheet add-in suggests a formula every time a user clicks into an empty cell. Calls arrive by the million, users expect an answer before they start typing, and the developer has been cutting big workbooks into pieces to fit each request.

Claude Haiku 5.5 fits this profile. Anthropic launched it on October 7, 2026 as its most capable model tuned for high-volume and latency-sensitive work. It came with a 1M token context window, which is the amount of text a request can hold, and 128k max output tokens. It also supported adaptive thinking together with the effort parameter.

The developer selects it with the model ID `claude-haiku-5-5`. If the add-in was written for Claude Haiku 4.5, the switch needs testing first, because code written for that model can break on Claude Haiku 5.5.